**Q: Our phone system reports call length in seconds. HubSpot's call duration field is seconds too, so I can pass it straight through?**

It is not in seconds. On the HubSpot `calls` object, `hs_call_duration` is measured in milliseconds, so a 90-second call is written as 90000. Multiply your phone system's figure by 1,000 before sending it.

The HubSpot CRM API reference in the `hubspot` plugin of `anthropics/claude-tag-plugins` gives these key properties for calls: `hs_call_title`, `hs_call_body`, `hs_call_duration`, `hs_call_direction`, `hs_call_status` and `hs_timestamp`. Calls are CRM objects created with `POST /crm/v3/objects/calls`, and `hs_timestamp` must be included on create, as either ISO-8601 or epoch milliseconds.